Update Bundle in the Claude Tag API (beta, Claude Enterprise organizations only) checks the `instructions` text and returns `400` in three cases. The first is text longer than 10,000 bytes of UTF-8, counted in bytes and not characters. The second is non-empty text with no visible character, such as white space alone. The third is text holding hidden characters, such as control characters, directional formatting characters, or runs of invisible characters.